**Looping over batch output with `await foreach`**

The maintainer of a hiking-trail app has a finished bulk job of trail summaries from Claude. She planned to await one big list and walk it with an ordinary `foreach`, and she wants to know what the loop should really look like.

In the Anthropic C# SDK, results of the Message Batches API (many requests submitted as one batch) are iterated asynchronously. The loop is an `await foreach` over `client.Messages.Batches.ResultsStreaming(batch.ID)`, where `client` is an `AnthropicClient`:

```csharp
await foreach (var item in client.Messages.Batches.ResultsStreaming(batch.ID))
{
    if (item.Result.TryPickSucceeded(out var ok))
    {
        Console.WriteLine($"{item.CustomID} succeeded");
    }
}
```

Every `item` exposes two things. `CustomID` is the label she gave the request, such as a trail number, and `Result` is the outcome of that request. Items can come in any order, so `CustomID` is what tells her which trail a summary describes.